**Q: We're still at the proposal stage with zero PRs open. I figure project-artifact can still lay out the plan, just without any commit details. True?**

True. With no PRs open yet, the project-artifact skill has the Workstreams tab hold the planned X.Y sequence, where X is the dependency stage and Y a parallel PR within it, and the entries carry `next` status pills. Claude is told not to invent commit SHAs to fill the gaps. The per-PR detail reads "no commits yet — fills in once the branch is cut" until real commits exist.